You may want to approve an action that Claude Code's auto mode classifier blocked without having Claude retry it right away. An approval for later does this: the action's row disappears from the list, and the retry may come after the next message you send once Claude finishes. To give it, run `/permissions` in the terminal, open **Recently blocked**, press `Enter` on the row, and press `Esc`. It works this way as long as you haven't pressed `r` on another row in the same visit.